Two clicks create a relationship on a concept-map playground's canvas, the first on one node and the second on another, after which an arrow of the currently selected relationship type joins them. Reading a description needs only a hover, which brings up an absolutely positioned div over the canvas containing the text. These edge-drawing and tooltip patterns are laid down in the concept-map template of the Playground plugin's playground skill.